**Missing events from Cowork cloud sessions and chats**

When an OpenTelemetry collector on a Team or Enterprise plan gets nothing from Cowork's cloud sessions or from chats in the unified Claude experience, two conditions are worth checking. One is the compliance configuration: some, the HIPAA configuration among them, stop both kinds from sending events. The other is whether the collector is publicly reachable, with an `https://` URL whose hostname resolves only to public IP addresses. Those checks are part of the collector requirements for cloud sessions, which must be met before cloud sessions and chats can export.